A List workspaces call with no filter isolates the cause of a Claude Tag API `404` that has no error code. Send it with the failed request's key and headers; it names no resource, so its status is informative. A `200` means an ID in the original path, body, or query wasn't found, isn't your organization's, or refers to an Enterprise Grid workspace not yet set up. A `404` means the `experimental-claude-tag-2026-10-21` beta header is missing or the API isn't enabled; the beta is for Claude Enterprise organizations only. Fix any other status first.